**Why tool clearing does nothing in a short agent loop**

An agent loop on the Claude API that peaks around 15K tokens, like the one in the Claude Cookbook notebook "Cost Optimization on the Claude API" (August 9, 2026), sends the same requests with or without default tool clearing. The cause is the trigger, which is 100K tokens by default and sits far above that peak, so the edit never fires. This default belongs to the beta context-editing edit `clear_tool_uses_20250919`, enabled with `betas=["context-management-2025-06-27"]` and listed among the `context_management` edits as:

```python
{"type": "clear_tool_uses_20250919"}
```